If you want your code's calls to the Claude API to be made as yourself, look for the entry carrying your name and the **(you)** marker when creating a Developer API key. It appears under **Linked account** in the Claude Console's **Create key** dialog. Picking it ties the new secret to your own account, so the key acts as you. Claude Platform calls the result a personal key.